**When Claude Code Desktop shows "Routines" instead of "Scheduled"**

A user looking for **Scheduled** or **New task** in the Claude Code Desktop app may find **Routines** and **New routine** in their place. Those labels belong to the feature's earlier name, and clicking them is the equivalent step. "Routines" was also the former name for cloud scheduled tasks. Under the current naming, the place where both cloud tasks and local tasks appear together is the Scheduled tasks page.